**Field reference: which identifier goes where in a Claude Managed Agents multiagent session**

A multiagent session in Claude Managed Agents (beta, header `managed-agents-2026-04-01`, set automatically by the SDK) contains a primary thread and child threads, such as the ones in which subagents work. Four identifiers tie events to threads and replies to requests.

| Identifier | Where it appears | What it does |
|---|---|---|
| `session_thread_id` | On a subagent's request cross-posted to the primary thread | Names the thread that raised the request |
| `tool_use_id` | On a `user.tool_confirmation` the client sends | Picks out the paused tool call being allowed or denied |
| `custom_tool_use_id` | On a `user.custom_tool_result` the client sends | Picks out the custom tool call being answered |
| `parent_thread_id` | On an advisor thread in the session's thread list | Points at the primary thread |

Cross-posting means that a subagent's approval requests and custom tool calls are copied onto the primary thread, so one session stream shows them all. `session_thread_id` tells the client where a request came from, but replies leave it out. The server locates the thread from `tool_use_id` or `custom_tool_use_id`. A confirmation also carries `result`, which is `"allow"` or `"deny"`, and both reply types go through `client.beta.sessions.events.send`.

The last row concerns the advisor, a model that the primary thread consults mid-turn. Besides its parent, an advisor thread is marked by its `agent` field, `{"type": "advisor", "model": ...}`, which holds the advisor model that was configured.

Timing matters along with the identifier. Calls made with async tools are answered at each call's own event, not from an idle event. Calls cross-posted from the threads of a dynamic workflow run are likewise answered on arrival, with no wait for a `requires_action` idle.